A houseplant-care assistant keeps citing a forum that one customer distrusts, and she asks it to stop for the rest of their chat. The developer has been discarding answers that mention the forum after they are generated.

In Claude Managed Agents (beta), per-tool web settings such as domain filters can be changed in the middle of a session by updating the session's `agent.tools`. Adding the forum to `blocked_domains`, or narrowing `allowed_domains` to preferred sites, takes effect for the rest of that session. Permission policies on tools can be changed through the same update.

The new values belong to this session only and are not written to the underlying agent. The update needs an `idle` session with no open workflow run, and the `tools` array sent replaces the existing one, so it must include every tool that the session should keep.